A selection pass is the eval run during which a Claude cost search picks a configuration, and at one repeat it is weak evidence when the margin over the quality floor is thin. In a measured frontier-hard migration, the chosen pairing of model tier and effort scored 11 of 20 on its selection pass, one point over the floor. Three fresh confirm runs of the identical configuration then scored 11, 6 and 11. A one-point margin seen once can thus belong to a configuration that also draws a 6.